**Logs full of `<` and `>` going into `tool_result` content**

*So my background tool captures whatever the test suite prints, and there are angle brackets all over it. I've been forwarding it to Claude untouched in my async tool loop. Fine?*

Change that. The real output of a background tool, such as a test run, is untrusted, and the loop should escape its angle brackets before returning it as `tool_result` content. Anthropic's Python async tool loop example returns only a fixed summary from its stand-in tool, but it marks the spot with a comment:

```python
# Real output is untrusted: escape its angle brackets.
return f"{package}: 227 passed, 1 failed (test_login)"
```

Since your tool returns captured output where the example returns a fixed string, add the escaping step before that text becomes the result.